Certain patterns become visible only across many of an always-on agent's runs, and entries saved to memory during a run can become outdated. A developer can add a process that looks back over past sessions (the transcripts of the agent's messages and tool calls) and curates what is stored, swapping out stale entries and surfacing those cross-run patterns. Anthropic's "Building always-on agents" refers to this process as dreaming.